Trying out a change to a plugin needs no new `version` when its Claude Code marketplace was added from a local directory and the entry's `source` is a relative path such as `"./plugins/my-first-plugin"`. In that case the plugin's files are read where they sit, under `my-marketplace/plugins/` for a marketplace named `my-marketplace`. Save the edit and start a new session to pick it up. To pick it up in a session that is already open, run `/reload-plugins`.